Jonas administers Claude Tag for a logistics firm. The carrier-relations channel in Slack needs wider web access, and the quickest fix looks like loosening the configuration it already runs on. Finance and HR channels run on that same configuration.

That configuration is an environment, the sandboxed compute setup for a channel's sessions, including its network access setting. A change to an existing environment reaches every channel that runs on it, so finance and HR would get the wider access too. To affect only carrier relations, Jonas creates a new organization-shared environment, copies over the setup script and environment variables the work needs, and sets it on that channel's page under **Advanced > Sessions > Environment**.

Environment changes in Claude Tag reach new threads, so the team starts a new thread to see the result.